# How to Get a Report on Your Claude Code Working Habits

The `/insights` command in Claude Code reports on how you work, not on how many tokens you have used. It reads recent sessions stored on the machine where you run it. Sessions from other devices and from claude.ai aren't included.

**1. Run the command.** Type this at the Claude Code prompt:

```text
/insights
```

**2. Open the report.** The result is an HTML file. Claude Code writes the newest one to `~/.claude/usage-data/report.html`.

**3. Check the header for coverage.** One run analyzes up to 200 sessions that it hasn't seen before, and it skips very short ones. If any sessions were left out, the header gives the analyzed count followed by the total in parentheses, such as `200 sessions (412 total)`.

**4. Read the findings.** The report describes what you work on, lists friction points such as misunderstood requests or buggy code, and suggests ways to use Claude Code more effectively.

**5. Look for the auto mode estimate.** The report can also estimate how many permission prompts auto mode could have handled across your recent sessions. This applies when auto mode is available to the session and those recent sessions mostly ran without it.

**6. Compare with earlier runs.** Each run also saves a timestamped copy in `~/.claude/usage-data/`, so a new report doesn't overwrite older ones. The copies aren't permanent. At startup, Claude Code removes files older than `cleanupPeriodDays`, which defaults to 30 days, on the same schedule as the rest of your session data.